Platform availability for Resumable Messages, the Claude feature for resuming a paused turn, is beta in every case:

- Claude API
- Claude Platform on AWS
- Claude Models on Google Cloud (Anthropic managed)
- Claude Models on Google Cloud (Google managed)
- Microsoft Foundry
- Amazon Bedrock, except in AWS GovCloud
- Amazon Bedrock (bedrock-runtime), through InvokeModel only, not Converse, and not in AWS GovCloud